Randomization ensures balance between groups, so testing hypotheses about baseline differences is inappropriate. That is the reasoning Anthropic's clinical-trial-protocol skill offers for keeping p-values out of its baseline characteristics table. A protocol produced with the skill, which is distributed through the life-sciences repository, describes each arm's starting values and runs no statistical test between the arms. The rule belongs to section 9.4.5, Baseline Descriptive Statistics.